VistaPrint's plugin listing in the Claude marketplace names three kinds of business that the company can help with custom printed products: Food & Beverage; Health, Wellness and Beauty; and Retail. The list is open-ended, since the listing follows those three with "or something else", which extends the offer to businesses in other sectors.